Database connection strings need a check when self-hosted Claude Managed Agents is upgraded from 0.17.0 or earlier, in two kinds of deployment: those with a connection pooler, and those whose strings the operator wrote. Certain forms of connection string stop the migration, which is the database schema change included in the upgrade, or stop the server. Review the strings as part of preparing for 0.20.0.